**Q: Where does an engineering team jam up first once everyone is coding with AI agents?**

Anthropic Deputy CISO Jason Clinton points to testing and continuous integration (CI). In his July 21, 2026 article on securing Anthropic's AI-native software development lifecycle, he says that in his experience this stage quickly becomes the most painful bottleneck. Once most Anthropic developers were using agentic coding tools and running multiple agents at one time, the team could only move as quickly as humans could review code.

Anthropic sped up review by combining two kinds of automated checks, agentic and deterministic, and reserving human review for regulated or truly critical code. Clinton stresses that human accountability is still central to the process.